**Q: Bug? My Claude API request declares `code_execution_20260521`, yet response blocks label the caller `code_execution_20260120`.**

That is expected behavior. Response blocks always tag the caller as `code_execution_20260120`, whichever code execution tool version the request declared. Write your response-handling logic to match that string.

The two names are also interchangeable in `allowed_callers`, the array that controls who may call a tool. Both `"code_execution_20260120"` and `"code_execution_20260521"` are accepted, and a request using either tool version satisfies tools that list either caller. A tool defined like this can therefore be called from the sandbox in a request that declares `code_execution_20260120`:

```json
"allowed_callers": ["code_execution_20260521"]
```

Its caller tag in the response still reads `code_execution_20260120`.